Google Cloud (Anthropic managed) exposes the Claude API's beta List Workspaces endpoint through the host `claude.googleapis.com`. The URL contains the project from `ANTHROPIC_GOOGLE_CLOUD_PROJECT`, the location `global` and the segment `claudeOrganization/invoke`, followed by the usual path `/v1/organizations/workspaces`. Authentication uses a bearer token printed by `gcloud auth application-default print-access-token`.

```bash
curl https://claude.googleapis.com/v1/projects/$ANTHROPIC_GOOGLE_CLOUD_PROJECT/locations/global/claudeOrganization/invoke/v1/organizations/workspaces \
    -H 'anthropic-version: 2026-10-21' \
    -H "Authorization: Bearer $(gcloud auth application-default print-access-token)"
```